# How to use message threads on the Claude API (Python)

An ordinary multi-turn request to the Claude API uploads the entire conversation every time. A message thread keeps the conversation on the server, so later calls carry only what is new. The benefit grows as the history accumulates images, documents, or hundreds of tool results.

**1. Turn on the beta.** Message threads are a beta feature. Pass `betas=["message-threads-2026-08-12"]` on every threaded Messages request, both the one that creates the thread and those that continue it.

**2. Create the thread.** The first request looks like any other, with the full `system` prompt and `messages` history, plus `"thread": {"type": "create"}`. This call uploads everything, so it saves nothing yet.

**3. Continue the thread.** Each later request sends its new message and the ID of the previous response. It omits the system prompt, tools, and earlier turns.

**4. Keep caching on.** A thread does not cache the prompt for you. Leave `cache_control` on every request, continuations included.

```python
def first_request(model, max_tokens, system, history):
    return {
        "model": model,
        "max_tokens": max_tokens,
        "betas": ["message-threads-2026-08-12"],
        "cache_control": {"type": "ephemeral"},
        "system": system,
        "messages": history,
        "thread": {"type": "create"},
    }

def later_request(model, max_tokens, new_message, previous):
    return {
        "model": model,
        "max_tokens": max_tokens,
        "betas": ["message-threads-2026-08-12"],
        "cache_control": {"type": "ephemeral"},
        "messages": [new_message],
        "thread": {"type": "continue", "previous_message_id": previous.id},
    }
```

Here `previous` is the response message from the call just before. After each reply, replace it with the new response so that the next continuation points at the latest message. The top-level `{"type": "ephemeral"}` value turns on automatic prompt caching, which saves the model from reprocessing the prefix, while the thread saves the upload.